**How to work with a Postgres database through the Prisma plugin**

The Prisma plugin from the Claude plugin marketplace lets you manage databases in Claude Code in natural language. It is a Prisma MCP (Model Context Protocol) integration built for Postgres database management, schema migrations, SQL queries and connection string management. Once it is installed, you interact with your Postgres databases by writing prompts. The tasks below use example prompts from the plugin's marketplace listing.

**Create a database.** Provisioning new Prisma Postgres instances is done in conversation, and creating and configuring databases is one of the plugin's key capabilities:

> "Set up this project with a new database in us-east-1"

**Change the schema.** The plugin runs and manages schema migrations. One prompt can ask where the migrations stand and request a new table:

> "Check my migration status and create a new user preferences table"

**Ask about the data.** The plugin executes SQL queries and analyzes the results:

> "Show me all users who signed up this week and their activity levels"

**Browse the data.** For looking through your data, the plugin opens Prisma Studio:

> "Open Prisma Studio and show me the data in my users table"

**Start from a backup.** Handling backups is also among the key capabilities:

> "Create a new database from the most recent backup"

Connection strings are managed the same way, through conversational prompts to the plugin.